**Q: My single-cell reference and my Visium slide have different gene lists. I figured I could hand both to DestVI unchanged and skip any matching. Is that fine?**

No, the genes need matching first. DestVI, the scvi-tools method that estimates cell type proportions per spot, requires gene overlap between the single-cell reference and the spatial data. The scvi-tools skill in Anthropic's bio-research plugin therefore computes the shared genes and subsets both AnnData objects to them before any training:

```python
common_genes = adata_sc.var_names.intersection(adata_spatial.var_names)
print(f"Common genes: {len(common_genes)}")

adata_sc = adata_sc[:, common_genes].copy()
adata_spatial = adata_spatial[:, common_genes].copy()
```

`adata_sc` is the single-cell reference and `adata_spatial` is the spatial dataset. This preparation comes ahead of training CondSCVI, the reference model, and ahead of training DestVI itself.